Claude for Foundation Models, Anthropic's beta Swift package for Apple's Foundation Models framework (OS 27 betas), uses ordinary `do`/`catch` for error handling. The call on the `LanguageModelSession` goes inside `do`. Specific cases of `ClaudeError`, the package's type for provider errors that don't map onto `LanguageModelError`, are matched first, and a general `catch` comes last:

```swift
do {
  let response = try await session.respond(to: prompt)
  print(response.content)
} catch ClaudeError.missingCredential {
  // Prompt for an API key.
} catch {
  // Foundation Models errors (guardrails, context length, decoding) and transport errors.
}
```